**`search_results.matches` and `results_list`**

`search_results.matches` holds the matches that a Pinecone query returned for one keyword in the Claude Cookbook's Pinecone RAG tutorial, published February 18, 2024 as a Python notebook for claude-2.1. The notebook loops over those matches and reads `search_result["metadata"]["description"]` from each, which is the product description text. Every description is appended to `results_list`, one combined list shared across all keywords, and that list is later passed to Claude in the answer prompt.

```python
for search_result in search_results.matches:
    results_list.append(search_result["metadata"]["description"])
```